**An HTTP 403 from a workspace role update**

A 403 status can come back from `POST /v1/organizations/workspaces/{workspace_id}/members/{user_id}`, the Claude API call that changes a member's workspace role. Besides the general HTTP errors that every method may return, this Update Workspace Member endpoint has a specific code tied to status 403. It is found in the body under `error.details.error_code`, and its value is `sandbox_egress_restricted`.